**Worked Example: A Filer Reaches the Federal Tax Review in TurboTax**

Consider a TurboTax customer who has prepared a return and arrives at the federal tax review. This example follows that customer using what Anthropic's case study on Intuit reports; the case study names Claude without giving a model version.

**What the customer sees.** The federal tax review shows a summary of the customer's return. During this review, the combined work of Intuit, Anthropic and Amazon Web Services provides simple explanations of the tax calculations.

**How the explanation is produced.** Intuit combines Claude's natural language capabilities with its own proprietary tax knowledge engine. The case study says this combination gives consumers generative AI-powered explanations that are more comprehensive, precise and helpful, and that it does so throughout the tax filing experience.

**What the explanation is for.** It helps the customer better understand how the tax result is calculated, and it helps the customer feel assured that the taxes were completed correctly.

**What Intuit measured across customers.** Two outcomes are reported. First, customers rated the Claude-powered federal tax explanations higher on helpfulness than previous experiences that weren't powered by Claude. Second, Intuit observed an increased conversion rate for successful federal tax filings. Both results describe Intuit's customers as a group, and the case study states them as increases without giving their size.